**Q: My understanding was that a Claude Agent SDK agent has to load every tool up front before it can use any of them. Is there no way around that?**

Preloading everything isn't the only way. The Agent SDK has a built-in discovery tool named `ToolSearch`, which dynamically finds tools and loads them on demand instead of preloading all of them. With it, a tool gets located and loaded at the point it is needed during the run.

`ToolSearch` belongs to the built-in set that the SDK shares with Claude Code, next to tools like `Read`, `Bash` and `WebFetch`, so it isn't something you write yourself as a custom tool.